# AppFolio Realm-X: What the Claude Connector Covers

AppFolio Realm-X is a connector listed in the Claude marketplace for people who use AppFolio. A connector links Claude to another product so that work in that product can be requested from Claude. The listing's tagline is "Operate your portfolio directly from Claude," and its stated purpose is to let users get real work done in AppFolio through Claude.

The capabilities that the listing describes fall into three groups. The first is analysis and output: a user can have Claude go deep on data analysis and create reports and presentations. The second is automation, in which Claude builds complex workflows and triggers them, and those workflows run in AppFolio. The third is direct action, which the listing spreads across four areas of work: leasing, maintenance, accounting, and communications.

How Claude carries out this work is also part of the listing's description. It says that the connector gives Claude "more than just API access." Claude can talk agent-to-agent with Realm-X, meaning that one agent communicates with another, and it can handle multi-step processes "from prompt to completion." In the listing's account, then, a job with several steps begins with the user's prompt in Claude and is carried through to its end, with Claude and Realm-X communicating as agents.